Mireille maintains a booking service and has just started a vulnerability scan from her terminal. She wants to see what the scan is doing, but she also needs screen space to read her conversation.

The Claude Security plugin for Claude Code has a live view for this. When a scan starts in a terminal session, the plugin's mod opens the view in a pane or a band above the prompt. It requires Claude Code v2.1.292 or later.

* To get space back, Mireille presses `Ctrl+X X`, which shrinks the pane to a band. Pressing it again hides the band.
* To bring the view back while the scan is still running, she enters `/claude-security-view`.
* To stop it from opening, she enters `/plugin configure claude-security` and changes the **Live scan view** setting.